The tax-season-organizer skill in Anthropic's Small Business plugin sets an order of preference for current-year tax figures. If a figure can be fetched from an authoritative place, meaning IRS.gov or a published IRS revenue procedure, Claude should use it and cite where it came from and the date it was fetched. If it cannot be fetched, the fallback is to ask the business owner, never to guess. The skill's reason: "A bracket table invented from memory looks exactly like a real one on the page."